# Runbook: telling a mismatched MCP credential from an invalid one in Claude Managed Agents

An agent's MCP (Model Context Protocol) server can end up without working auth in two different ways. Both involve the vault, the credential store attached to a session with `vault_ids`.

## Case A: no credential matches the server's URL

Vault MCP credentials (`mcp_oauth`, `static_bearer`) are looked up by `mcp_server_url`, and they are the only means of authenticating an MCP server. If the lookup finds nothing, the connection is attempted with no authentication.

Compare the credential's URL with the agent's declared `url`, here `https://tools.example.com/mcp`:

| Credential's `mcp_server_url` | Result |
|---|---|
| `https://Tools.Example.com/mcp` | Match, since the host is lowercased |
| `https://tools.example.com:443/mcp` | Match, since a default port is stripped |
| `https://tools.example.com/mcp/` | Match, since a trailing slash is stripped |
| `https://tools.example.com:8443/mcp` | No match: non-default port |
| `https://eu.tools.example.com/mcp` | No match: different subdomain |
| `https://tools.example.com/v2/mcp` | No match: different path |

The comparison is normalized, so byte-for-byte equality is not needed. The scheme is lowercased along with the host.

## Case B: the credential is invalid for the server

Session creation gives no warning here, because an invalid credential does not stop the session from being created. Look in the session's events for `session.error`, which describes the MCP auth failure.

The failure is not final. Managed Agents tries to authenticate again at the next transition from `session.status_idle` to `session.status_running`, so that is the moment to watch for a different outcome.